Each bill that a community theater receives from its lumber yard is sent to Claude twice: once for the header details and once for the rows of plywood and paint. The volunteer who maintains the props-and-sets budget app would rather make one call.

One request with structured outputs on Claude Platform handles both. The feature makes Claude's response follow a JSON schema, and that schema can hold single values next to a list of repeated records. In the Anthropic Python SDK, the rows get their own Pydantic class, and the parent declares `line_items: list[LineItem]` beside the invoice number, date, customer name and total:

```python
import anthropic
from pydantic import BaseModel

class LineItem(BaseModel):
    description: str
    quantity: float
    unit_price: float

class Invoice(BaseModel):
    invoice_number: str
    date: str
    total_amount: float
    line_items: list[LineItem]
    customer_name: str

client = anthropic.Anthropic()
invoice_text = """Invoice #771, 2024-02-10, Elm Street Players
4 plywood sheets at $40.00 each
2 cans of paint at $30.00 each
Total: $220.00"""

response = client.messages.parse(
    model="claude-opus-5-6",
    max_tokens=4096,
    output_format=Invoice,
    messages=[{"role": "user", "content": f"Extract invoice data from: {invoice_text}"}],
)
print(response.parsed_output)
```